A nightly job at an insurance broker turns down staff requests for a connector. One night it logs a `503`, and Sven, the engineer on call, assumes that the failed call changed nothing.

That assumption is unsafe with the Claude API's Deny Connector Request endpoint, `POST /v1/organizations/connector_requests/{directory_connector_id}/deny`. Denying is done in steps that each take effect on their own, so a `503` means the call may have stopped part of the way. Members it already denied stay denied. Repeating the call finishes the work, so Sven changes the job to send the same request again after a `503`.

Each attempt needs `anthropic-beta: ce-connectors-2026-09-16` and an Admin API key with the `write:connector_requests` scope. The Connectors API is in beta for Claude Enterprise organizations only; Claude Platform (Claude Console) organizations and organizations with HIPAA readiness enabled do not have it.